Arjun, a sales manager, hears that IT will start clearing old conversations after 60 quiet days. He pins his favorite pricing chat to the top and assumes that it is now safe.

Pinning doesn't protect it. Under automatic deletion of idle sessions in Claude Desktop on third-party (3P), which administrators turn on with keys such as `chatSessionRetentionDays`, pinned sessions aren't exempt. Idle time counts from the session's last activity, such as a message, or from when the app imported the session, whichever is later.

Whether viewing the chat helps depends on the version. In Claude Desktop 20.10192.0 or later, opening a chat or a task also counts as activity. Before Claude Desktop 20.10192.0, opening one counts as activity only until the app quits. To keep the chat, Arjun can send a message in it within the period, or open it on 20.10192.0 or later.